**How to prepare for Enterprise Frontier Safeguards on Claude Platform on AWS without Legacy ZDR**

These steps are for an organization that has no Legacy Zero Data Retention (ZDR) arrangement and wants to use Enterprise Frontier Safeguards (EFS), which is in beta.

1. **Confirm the prerequisites.** You need three things: the Admin role in the Claude Console, access to EFS for your organization, and IAM permissions for your IAM principal.
2. **Sign in as Admin.** In the AWS Console, open the **Claude Platform on AWS** service page, select **Admin**, and click **Sign in**. Do this before you follow any link to the Claude Console, because a link opens in whichever Anthropic organization your browser is signed in to.
3. **Create a new workspace.** Go to the Workspaces page at https://platform.claude.com/settings/workspaces. Make a fresh workspace for EFS even when others exist.
4. **Choose the region with care.** The **AWS region** setting can't be changed afterward. Anthropic suggests `us-east-2` so that you avoid network transfer costs, though it isn't required.
5. **Leave the card unselected.** Don't select the **Enterprise Frontier Safeguards** card at creation. It needs your storage bucket, and you add that bucket after the workspace exists.
6. **Hold traffic.** Send no requests to the workspace until you have turned EFS on for it.

With the workspace created, you move on to adding your bucket and then turning on EFS.